**First agent, so go easy on me. It's a TypeScript research bot on Claude's tool runner, and I want old turns condensed at about 75,000 tokens. What goes in the config?**

The feature you want is server-side compaction, a beta in which the Claude API summarizes the conversation once it reaches a token threshold. On `client.beta.messages.toolRunner`, you set two options as a pair. `betas` carries the beta name, and `context_management` holds an edit that says when to compact:

```typescript
const runner = client.beta.messages.toolRunner({
  // ...
  betas: ["compact-2026-01-12"],
  context_management: {
    edits: [{ type: "compact_20260112", trigger: { type: "input_tokens", value: 75_000 } }]
  }
});
```

Your 75,000 is allowed, because the threshold only has to be 50,000 tokens or more. If an older example shows `compactionControl`, skip it: the SDK for API version `2026-10-21` no longer has that option.